Every Monday, Elena, a marketing manager at a subscription meal service, exports query results, builds charts by hand and assembles a document for her director. She has also been asked for a forecast of cancellations. Raw rows from a database would solve only the first step of her week.

Blaze SQL, a plugin in the Claude marketplace that lets Claude query a database or warehouse, is presented as covering more than queries. Its listing calls BlazeSQL "a comprehensive Business Intelligence layer" and says it also enables visualization, dashboards, advanced statistical analysis, predictive analytics, scheduled reports, and custom PDF or interactive HTML reports. Set against Elena's tasks, the charts fall under visualization and dashboards, the Monday routine under scheduled reports, and the forecast under predictive analytics. For the director's document, the listing names two formats: custom PDF or interactive HTML.